An IT director has read that Anthropic can monitor for misuse without keeping customer data, and he wants to know how his company would begin and whether outside help exists. When Anthropic opened Enterprise Frontier Safeguards (EFS) in public beta, it said eligible customers would be notified with instructions on how to get started. Two documents serve different readers on his team: the developer docs explain how to set EFS up, and the security whitepaper explains how the architecture works. A company can also deploy EFS through consulting partners such as Accenture, Deloitte, KPMG and PwC. EFS is available on the Claude Platform, Claude Platform on AWS, Amazon Bedrock and Claude on Google Cloud.